Ingrid manages infrastructure from a Mac. Under Claude Code's Bash sandboxing, which limits where Claude's shell commands write and which hosts they reach, `terraform` fails TLS verification, `docker` commands fail, and `dig` reports `Could not resolve host`.

All three have the same fix, which is to run the program unsandboxed. It applies when:

- `docker` commands fail.
- `gh`, `gcloud`, or `terraform` fails TLS verification on macOS.
- `ssh`, `dig`, or a database client reports `Network is unreachable`, `Could not resolve host`, or `Operation not permitted`.

Commands that match a pattern in the `sandbox.excludedCommands` setting can run unsandboxed. Such a command has the same access to files and hosts that Ingrid has, so she should keep each pattern narrow.